Nadia has just been handed an Admin API key with the `read:plugins` scope for her university's Claude Enterprise organization. Before writing any application code, she wants to confirm from a terminal that the key can read the Plugins.

The quickest check is a bare List Plugins request to the Claude API. With the key stored in the `ANTHROPIC_API_KEY` environment variable, she runs:

```bash
curl https://api.anthropic.com/v1/organizations/plugins \
    -H 'anthropic-version: 2026-10-21' \
    -H "Authorization: Bearer $ANTHROPIC_API_KEY"
```

The key travels as a Bearer token in the `Authorization` header, and no query parameters are given. The `anthropic-version` header is needed here because the request omits the optional `anthropic-beta: ce-plugins-2026-09-01` header. This call works only where the Plugins API is available, which excludes Claude Platform (Claude Console) organizations and organizations with HIPAA readiness enabled.